**Cleared turn-scoped messages in usage and token counts**

A cleared turn-scoped system message is one with `clear_at: "next_user_message"` that now has a user message somewhere after it. It remains in the `messages` array of the Claude Messages API request, but the model no longer receives its text. Token accounting tracks what renders, so the cleared message contributes no input tokens, neither to the usage reported in the response nor to a token count of the request. The feature is in beta and needs the `mid-conversation-system-clear-at-2026-08-21` header.